**How can I find everything the worker did for a single job in a Claude Managed Agents self-hosted sandbox?**

Look for the `anthropic.environment.work` span. The environment worker emits one per work item and groups its activity beneath it: a span for every tool it runs and a span for every request it sends. This applies to the worker in the Python, TypeScript, and Go Anthropic SDKs, with SDK tracing set up in the worker's process.

The tree can go one level deeper. When the worker sends a tool result, the Claude API's span for that request nests under the SDK's span for the same request, so you can follow the result from your sandbox into the API.